**`traceparent` absent from a Claude API request**

The `traceparent` header tells the Claude API which existing OpenTelemetry trace its spans should join. If a request arrives without it, the API still emits spans and delivers them to your Console telemetry destination (the registered OTLP endpoint), but they start a new trace. This differs from a header whose sampled bit is off, in which case the API emits no spans for the request. API-side spans are a beta feature of the Claude API only.